"Frontier intelligence a trading firm can trust," Anthropic's customer case study on Jane Street, ends on a quotation about the firm's capacity to act on its ideas. It reads: "We've always had more ideas than we've had the bandwidth to execute on. Agents like Claude have dramatically improved our velocity, multiplying the impact each person can have."